A game developer prefers that his Claude Code sessions stay disconnected from Remote Control unless he asks. His settings say so:

```json
{
  "remoteControlAtStartup": false
}
```

That Boolean key decides whether Remote Control connects automatically when an interactive session starts, and `false` makes Claude Code wait for the `/remote-control` command. This afternoon he is launching one long refactoring session that he does want connected from the beginning, and he wonders whether he must flip the setting and flip it back.

He can leave the file alone. The `--remote-control` flag is the per-session override: it turns Remote Control on for that single session even though `remoteControlAtStartup` is `false`.

```bash
claude --remote-control
```

Later sessions started without the flag follow the setting again. One separate key blocks this route: when `disableRemoteControl` is `true`, Claude Code refuses the flag.